**My site uses Jetpack. My understanding is that the WordPress plugin for Claude should still work with it, and that I sign in through WordPress.com. Correct?**

Both points are correct. The WordPress plugin's listing in the Claude marketplace states that it works with any site built on WordPress.com or through the Jetpack plugin, so the Jetpack route is one of the two that it names. The setup instruction is a single one: authenticate through WordPress.com to set up the connection, then start chatting. From there you can ask for work on your existing site, such as refining pages or updating menus.